`allowClaudeInChromeWithManagedMcp` is a Boolean managed setting in Claude Code, available from v2.1.282. When it is `true`, the built-in Claude in Chrome server can run alongside a deployed `managed-mcp.json`, the file through which an organization takes exclusive control of MCP (Model Context Protocol) servers. The default is `false`, and with that value a deployed `managed-mcp.json` blocks Claude in Chrome in terminal sessions. The key is read only from the device's own managed settings.

```json
{
  "allowClaudeInChromeWithManagedMcp": true
}
```